**Where chunk embeddings are kept in RAG**

Embeddings are long lists of numbers, and a RAG (retrieval-augmented generation) system built with Claude has to keep them, compare them and search through them. In Claude Academy's example, the normalized values [0.944, 0.331] for a Medical Research chunk and [0.295, 0.955] for a Software Engineering chunk need such a home until a user submits a query. The specialized kind of database optimized for those three jobs is called a vector database.